**Q: I enabled a plugin that includes an MCP server, ran `/reload-plugins` in my Claude Code terminal session, and got a message about re-reading the whole conversation. The new tools aren't there. What happened?**

Claude Code declined to apply the reload. It does that when a reload would add or remove a plugin MCP server or the `LSP` tool and the change would invalidate the prompt cache. The line it prints looks like this:

```text
This reload changes MCP tools (<server>) — your next message will re-read the whole conversation instead of using the cache. Run /reload-plugins --force to apply.
```

If you accept that your next message won't use the cache, run `/reload-plugins --force`, and Claude Code applies the change anyway.